# One provider, three cloud platforms

Terraform configurations that use the Anthropic provider can target cloud platforms as well as the Claude API. Each platform has its own set of usable resource types, and the provider block's `workspace_id` changes meaning between them.

**Where the provider acts.** For Claude Platform on AWS and for Claude Models on Google Cloud (Anthropic managed), `workspace_id` takes the place of `organization_id` and selects the workspace to act in. Create that workspace before the first `terraform plan`. The argument grants no access: what the cloud credentials can reach is decided by the cloud's IAM. For Claude Managed Agents on Amazon Bedrock, `workspace_id` identifies an Amazon Bedrock project.

**Types shared by Claude Platform on AWS and Google Cloud.** Both accept these resources, along with any data sources they have: `anthropic_workspace`, `anthropic_external_key`, `anthropic_telemetry_destination`, `anthropic_beta_agent`, `anthropic_beta_environment`, `anthropic_beta_vault`, `anthropic_beta_vault_credential`, `anthropic_skill`, `anthropic_beta_memory_store` and `anthropic_beta_memory`. Both also accept `anthropic_beta_skill`, `anthropic_beta_telemetry_destination`, `anthropic_beta_workspace`, `anthropic_compliance_settings` and the `anthropic_models` data source. A type with `beta_` in its name calls a beta API.

**What Google Cloud adds.** Three items extend the shared set there, and none of them appears among the types usable on Claude Platform on AWS:

| Item | Kind |
| --- | --- |
| `anthropic_beta_deployment` | Resource |
| `anthropic_rate_limits` | Data source |
| `anthropic_workspace_rate_limits` | Data source |

**The Bedrock set.** Claude Managed Agents on Amazon Bedrock has three resources of its own, each with its data source: `anthropic_beta_bedrock_agent`, `anthropic_beta_bedrock_memory_store` and `anthropic_beta_bedrock_memory`. The `bedrock` in those names separates them from the agent and memory types of the other two platforms. Claude Platform on AWS and Claude Managed Agents on Amazon Bedrock are therefore different targets, even though both involve Amazon's cloud.